A recipe-app team keeps a spreadsheet of agent sessions that somebody has already looked over. Rows go stale whenever an old session picks up fresh activity, and the developer who maintains the sheet is tired of working out which ones need a second pass. The agents run on self-hosted Claude Managed Agents.

Risk detection already works on that incremental basis. Its first check reviews sessions from the last 28 days. From then on, a check runs daily and reviews the sessions that are new or changed since the last check. A session that began this morning qualifies as new, and an older session that changed after yesterday's check qualifies too. For budgeting, this means that the daily workload follows the amount of new and changed sessions, with each review calling Claude Haiku 5.5 through the server's inference provider.